**Following the data in a Claude web fetch**

A fetch involves three parties: the application that sends a request to `/v1/messages` with the `web_fetch` tool, Anthropic, which runs the tool, and the publisher whose site holds the webpage or PDF. The tool's data handling terms are stated for that endpoint and tool together, and they are easiest to learn one party at a time.

The application receives the material. Fetched web content comes back inside the API response, in a `web_fetch_tool_result` block.

On Anthropic's side, web fetch is eligible for zero data retention, abbreviated ZDR. Two qualifications limit that status. First, restrictions apply to Covered Models. Second, the tool version matters. Versions from `web_fetch_20260209` onward use dynamic filtering, meaning that Claude can write and run code to filter a page before it reaches the context window. For that reason these versions are, by default, ineligible for Legacy ZDR and for EFS ZDR. The group includes `web_fetch_20260309` and `web_fetch_20260318`. The basic version, `web_fetch_20250910`, has no dynamic filtering and is not part of that exclusion.

HIPAA eligibility is a separate status with a different answer: web fetch is not eligible. ZDR eligibility does not carry over to it.

The publisher is the third party, and it acts under its own rules. A site might keep request data, for example the URL that was fetched and the metadata of the request, as its own policies provide. If Claude fetches `https://example.com/article`, the operator of that site might hold a record of the request even though the tool itself is ZDR eligible.